**We're thinking of showing Claude's free-form commentary next to the product results in our furniture store's assistant. The listings still come from our catalog, so does the label stay the same?**

It changes. Claude Platform classifies offerings as promptable or non-promptable by what end customers can do, and a shopping assistant that returns Claude's unrestricted replies alongside catalog listings is promptable. Keeping the listings on screen doesn't offset that.

The non-promptable version returns catalog listings. Shoppers can still describe what they want in their own words, and the typical retail shopping assistant is non-promptable for limited output because what comes back is matching listings from your catalog. If the commentary is Claude's unrestricted reply, classify the assistant as promptable.